An engineer runs an HTTP server for a print shop's ordering system. One operation cannot finish unless the client supports a particular feature, yet some clients never say they have it. For now he returns a vague failure and picks an HTTP status by guesswork.

The Model Context Protocol (MCP) specification version 2026-07-28 settles both choices. When processing a request requires a capability that the client left out of the request's `clientCapabilities`, the place where a client declares what it supports, the server returns `MissingRequiredClientCapabilityError`. Its code is -32021, and the schema names that number with the constant `MISSING_REQUIRED_CLIENT_CAPABILITY`. Because his server runs over HTTP, the response status code MUST be `400 Bad Request`. The error's `data` also carries `requiredCapabilities`, which names what the client lacks.